Files under `inventory/` or `safeguards-data/inventory/` in an Enterprise Frontier Safeguards customer-owned bucket (beta) are reports that Amazon S3 delivers into the bucket itself. The first location receives daily reports on `slab/` and `media/`. The second receives two further reports on the `slab/` and `media/` prefixes under `safeguards-data/`. All of them come from the S3 Inventory configuration created by the setup file that the Claude Console provides.